**`/tasks` in Claude Code 2.1.329**

The `/tasks` command in Claude Code gained four kinds of entries in version 2.1.329 (November 19, 2026): the session's scheduled tasks, `/loop` wakeups, the goal, and the conversation's forks. Pressing x stops one of them after asking for confirmation. The same release changed the `/tasks` header and the footer's background count to a single number that covers shells, monitors, MCP calls, agents, workflows and scheduled tasks.